**Q: Our custom meeting interface on the Zoom Meeting SDK for Android is flaky. Since we ship our own screens, I figure the default UI is irrelevant and I should debug the rendering code straight away. Right?**

No. The default UI is where the Zoom plugin's Android troubleshooting guide tells you to begin. This partner-built plugin for Claude, in the GitHub repository anthropics/knowledge-work-plugins, lists three steps under "Custom UI instability," and the opening one is "Validate default UI parity first." After that, re-check the ordering of your event registration before rendering operations. The remaining step is defensive: guard your code against user stream references that are null or that arrive late.